A downgrade from Claude Fable 5.2 or Claude Mythos 5.2 is any move to a model released earlier, since none of those reads their `thinking` blocks. Claude Fable 5.1, Claude Opus 5.5 and a refusal-fallback model all count. The blocks are dropped as `model_binding_mismatch`, and the response is a 200 in both `"error"` and `"drop_block"` modes of `prefix_mismatch_behavior`. On 2026-11-25, Claude Fable 5.1, Opus 5.5, Sonnet 5.5, Haiku 5.5 and Opus 5 each dropped Claude Fable 5.2's blocks on the Claude API.